**The word after `⏎` in a Claude Code mod's text field**

A bold label, a visible cursor, and a return sign (`⏎`) followed by a word such as "save" mean that a text field in a Claude Code mod holds the focus. That field is the `Input` element, and the word comes from its `submitLabel` prop. Before the focus arrives, the user sees just the `label` and the `placeholder`. The placeholder gives way as soon as typing begins.

```javascript
Input({
  key: 'title',
  label: 'Title',
  placeholder: 'Type a title and press Enter',
  value: '',
  submitLabel: 'save',
  onSubmit: () => {},
})
```